`BASE_URL` is the `.env` setting that holds the public URL of the Linear × Claude Managed Agents bridge, a quickstart in `anthropics/claude-quickstarts` that connects Linear issues to a Claude Managed Agent. Setting it is the first step of local setup. Copy the example file, then open a tunnel:

```bash
cp .env.example .env
ngrok http 3000
```

`cloudflared tunnel` works as an alternative to ngrok. Note the public URL that the tunnel gives and set it as `BASE_URL` in `.env`. Every later step of the local checklist uses that URL.